Running an internal investigation in the employment-legal plugin of Anthropic's Claude for Legal involves five commands. A new matter begins with `/employment-legal:investigation-open`, and documents and notes go in through `/employment-legal:investigation-add`. Questions against the log of an open investigation use `/employment-legal:investigation-query`. The privileged memo is drafted or updated with `/employment-legal:investigation-memo`, and a summary for a specific audience is drawn from it by `/employment-legal:investigation-summary`. One skill sits behind all five: internal-investigation.